In best-practices.md, the earnings-analysis skill of Anthropic's earnings-reviewer plugin (anthropics/financial-services) tells the writer of an earnings update to lead with the conclusion: whether results beat or missed expectations, and whether estimates move up or down. Variances are to be quantified, for example "beat by $120M or 3%", and the report has to explain why results differed from what was expected. Vague language, such as "Strong performance" with no numbers attached, is listed as a common mistake.